OAuth should be required on every upstream MCP server, meaning each MCP server that sits behind an MCP tunnel on Claude Platform (research preview). Configure it as the MCP authorization spec describes. OAuth adds defense in depth on top of the tunnel's transport authentication, and it allows user-level authorization at the data layer. Scope matters as well: each server should expose only the tools and data that its purpose requires.